Under 500 words is the target for a summary of a TRES Finance report export, and the limit is lifted only if the user requests more detail. A report with many findings is handled by giving priority to the top 5 and noting the remainder as "N more items", which the user can then ask about. Both limits are style rules that `tres-report-analyzer`, a skill in the TRES Finance plugin for Claude Code, sets for Claude.